Reusing connectors' tool lists after a cloud session restarts is possible in Claude Code 2.1.285 through one environment variable. Under this change only connectors benefit: other MCP servers connect at startup and are not cached anymore. The behavior applies when the variable is placed among the cloud environment's variables, not in a settings file, and the setting is `MCP_DISCOVERY_CACHE=1`.